A product manager for a virtual events platform has two items on one ticket: tell attendees whether their setup is good enough, and get them into the event. She assumes that a single Zoom library does both. According to the probe-sdk skill in the partner-built Zoom plugin for Claude (in Anthropic's knowledge-work-plugins repository), the Zoom Probe SDK covers only the first item. The skill says to use it when the user needs "client-side diagnostics and readiness scoring (device/network/browser capability), not meeting/session join." Her team can use the Probe SDK on the attendee's side to assess the device, the network and the browser. Joining is a separate job, and the skill sends embedded meeting flows to the plugin's meeting-sdk skill and custom real-time session UX to its video-sdk skill.